To update a Qt window on the main thread with video from the Zoom Video SDK for Linux, the architecture guide in the partner-built Zoom plugin routes each frame through Qt signals and slots. The SDK callback `onRawDataFrameReceived(YUVRawDataI420* data)` turns YUV into a `QImage` and emits the signal `frameReceived(QImage frame)`, which the guide calls thread-safe. The receiving slot sets the pixmap:

```cpp
connect(renderer, &QtVideoRenderer::frameReceived, 
        this, [this](QImage img) {
    // Update UI on main thread
    videoLabel->setPixmap(QPixmap::fromImage(img));
});
```

The emitting class, named `QtVideoRenderer` in the guide, derives from `QWidget` and from `IZoomVideoSDKRawDataPipeDelegate`.